`ThinkingConfigDisabled` is the Claude Java SDK config that turns thinking off. On Claude Opus 5, where thinking is on by default, its acceptance depends on effort, the level set through `OutputConfig`. The API allows it when effort is `HIGH` or lower. A request that combines it with `XHIGH` or `MAX` is rejected with a 400.